The Claude Enterprise pre-launch checklist has nine items:

- Review the important considerations before setting up identity management.
- Verify the domain, then configure and test single sign-on (SSO).
- Configure user provisioning.
- Complete a security review with IT and information security teams.
- Document data retention policies.
- Configure Compliance API and Audit log access.
- Set up Connectors.
- Assign admin roles.
- Complete Claude Code seat configuration.